**Safety assessment committee: unblinded comparisons**

A safety assessment committee is the group a sponsor selects to review safety information for Investigational New Drug (IND) safety reporting. Among its tasks, the FDA Draft Guidance for Industry "Safety Assessment for IND Safety Reporting" says it should perform unblinded comparisons of event rates in the investigational and control groups, as needed. The stated reason is so that the sponsor may meet its obligations under § 312.32(b) and (c). The passage appears as a quotation in the protocol template that Anthropic's clinical-trial-protocol skill, in the anthropics/healthcare repository, includes.